The chat preview of an Excel verification workbook made by Claude in Claude.ai shows the workbook's structure. The real file holds more: working formulas, conditional formatting that highlights issues, dropdown filters for exploring results and detailed calculation notes. Users should download and open it to see how the verification works and to learn techniques they can apply when checking other papers.